To steady unstable raw data in an Electron app built on the Zoom Meeting SDK, a developer can put limits on queue size with bounded queues and separate the work into workers. Frame sampling rates can be lowered in cases where the renderer process or the main process becomes saturated. Unsubscription should also happen gracefully on leave or cleanup. These three measures appear under "Raw data instability" in the Electron troubleshooting page "Common Issues" of the Zoom plugin for Claude.